One or two days, down from weeks, is the onboarding time Anthropic claims for developers who learn a codebase with an AI agent's help. Instead of taking senior colleagues away from their work, the newcomer puts questions about architecture, feature implementations and design patterns to the agent. Anthropic says critical systems then stop being understood by only a handful of senior engineers. This is one of the benefits listed in its article "What are the key benefits of transitioning to agentic coding for software development?"